# Code Review Checklist for an SDK v1 TypeScript MCP Tool

This checklist draws on the Node/TypeScript guide in the mcp-builder skill of the anthropics/skills repository. That guide covers v1 of `@modelcontextprotocol/sdk`; it suits only projects that already depend on v1, and new servers should use the v2 guide.

- **Inputs are validated at runtime with Zod.** Look for a `z.object({...})` schema whose fields chain validators. Custom messages can be attached, as in `z.string().min(1, "Name is required")` and `z.string().email("Invalid email format")`. Numbers can be bounded in the same way, as the guide's age field is with `.int(...)`, `.min(0, ...)` and `.max(150, ...)`.

- **Extra fields are forbidden.** A schema that should accept only its declared fields ends in `.strict()`.

- **Both output formats are available.** The guide recommends a `response_format` parameter, with Markdown as the human-readable default and JSON as the machine-readable alternative:

```typescript
enum ResponseFormat {
  MARKDOWN = "markdown",
  JSON = "json"
}

const inputSchema = z.object({
  query: z.string(),
  response_format: z.nativeEnum(ResponseFormat)
    .default(ResponseFormat.MARKDOWN)
    .describe("Output format: 'markdown' for human-readable or 'json' for machine-readable")
});
```

- **Common code lives in reusable functions.** The guide's model is a generic request helper with this signature:

```typescript
async function makeApiRequest<T>(
  endpoint: string,
  method: "GET" | "POST" | "PUT" | "DELETE" = "GET",
  data?: any,
  params?: any
): Promise<T>
```

Inside, the helper calls axios at `${API_BASE_URL}/${endpoint}` with `timeout: 30000`. Both the `Content-Type` and `Accept` headers are `application/json`. On success it hands back `response.data`, and on failure it throws the caught error again rather than formatting it.